A currency-exchange kiosk chain added a Claude assistant to its app, backed by a tool that returns live rates. Travelers ask what a euro costs right now, and too often the assistant replies without looking anything up. The tool's description reads only "Returns exchange rates."

That text is the place to fix the problem. In the Claude API, Claude relies on a tool's `description` to decide when to use the tool, so the description should name the moments that call for it as well as the job it does:

```json
"description": "Returns live exchange rates. Call this when the user asks about current prices or recent events affecting a currency."
```

The change matters most on recent Claude Opus models. They reach for tools more conservatively, and trigger conditions written into the description measurably raise the should-call rate, meaning how often a needed call is made.